**For teams that know Legacy ZDR: what EFS asks of you**

Legacy ZDR and Enterprise Frontier Safeguards (EFS, in beta) are both forms of Zero Data Retention for Claude, yet EFS gives the customer work that someone familiar with Legacy ZDR may not expect.

**The baseline.** Legacy ZDR runs real-time safeguards and has no automated safety monitoring. Once the API response is returned, Anthropic doesn't store the prompt or the response, apart from what is needed to comply with law or combat misuse.

**Monitoring is added.** Automated safety monitoring means automated systems that examine many requests together for patterns of misuse. Under EFS, the data they analyze sits in your cloud account.

**Review is your job.** EFS keeps Anthropic Human Review off at all times, so people at your organization review the findings.

**Storage is yours to provide.** EFS can't run without a Safety data bucket, your own bucket for Sealed Safety Data, which is the encrypted form of prompts, responses, and model reasoning. Whether a Case bucket for readable Transcripts and Safety Cases is also mandatory depends on where you use Claude:

- Claude Platform on AWS: required.
- Claude Models on Google Cloud (Anthropic managed): required.

A single bucket can serve as both, and that is the layout to plan.

**Activation takes time.** A workspace that is new or had no bucket usually begins using customer-owned storage within 10 minutes, with longer waits possible. Suppose the first new object lands in the bucket at 14:07. The additional 10-minute wait then runs until 14:17, regardless of when the setting was saved.